Staff at a law publisher report that the company's plugins have disappeared from Claude Desktop. The administrator opens the managed configuration and finds the address that distributed them still in place under `organizationPluginsUrl`.

Claude Desktop v4.23118.0 (2026-11-05) removed `organizationPluginsUrl` as a breaking change. Plugins that it installed no longer load, even where the key is still set, so leaving the value in the profile or deploying it again does not bring them back.

The replacement is the managed key `allowedPluginMarketplaces`. The administrator moves plugin distribution to `allowedPluginMarketplaces` and stops relying on the old key. Any organization that still depends on `organizationPluginsUrl` loses those plugins on devices that update to v4.23118.0 or later, so the switch is best made before that update reaches them.